**Q: Total beginner here. I want people to log in to my web app with their Claude accounts. What do I click first?**

Begin in the Claude Console, where you need the Admin role in your organization. The feature you want is Sign in with Claude, currently in beta, and the opening steps are:

1. Create an OAuth app, which is the registration of your web app in the Console.
2. Under **What the app can do**, select "Sign in with Claude for individuals."
3. Accept the terms when you're prompted.

An organization managed through a cloud provider can't create an app, so check that yours isn't one. Redirect URIs, client authentication and the sign-in button on your login page come after these three steps.